**Chat and Cowork unified** is the organization setting with which Claude Science, Claude's beta toolset for scientific research, works best. A Team or Enterprise organization that keeps it off can still use Claude Science with fewer features, in Cowork tasks on members' own computers. Claude Science doesn't run in Cowork tasks in the cloud. The Cowork option isn't available to an organization that has HIPAA compliance enabled or uses a customer-managed encryption key for only some workspaces. Where a customer-managed key covers the whole organization, further steps and limits apply.